Teams deploying a Claude Agent SDK agent on Docker, on Modal, or on Kubernetes can start from existing code for each of those three platforms. Anthropic supplies this code alongside its Hosting cookbook, the notebook that walks through agent hosting. To find it, open the GitHub repository `anthropics/claude-cookbooks` and browse to the directory named `claude_agent_sdk/hosting`.